# Questions Developers Ask When First Tracing Claude Calls from Python

**What is the least code that shows me a span?**

A span is OpenTelemetry's record of one operation. To see the spans from the Anthropic Python SDK in your terminal, create a tracer provider, attach a processor that wraps the console exporter, and register the provider:

```python
from anthropic import Anthropic
from opentelemetry import trace
from opentelemetry.sdk.trace import TracerProvider
from opentelemetry.sdk.trace.export import ConsoleSpanExporter, SimpleSpanProcessor

provider = TracerProvider()
provider.add_span_processor(SimpleSpanProcessor(ConsoleSpanExporter()))
trace.set_tracer_provider(provider)

client = Anthropic()
message = client.messages.create(
    model="claude-opus-5-6",
    max_tokens=1024,
    messages=[{"role": "user", "content": "Name three prime numbers"}],
)
```

**Which module does each name come from?**

`trace` comes from `opentelemetry`. `TracerProvider` lives in `opentelemetry.sdk.trace`, and both `ConsoleSpanExporter` and `SimpleSpanProcessor` are in `opentelemetry.sdk.trace.export`.

**Do I have to pass the provider to the client?**

No. With a provider registered through `trace.set_tracer_provider(provider)`, an `Anthropic()` client built without any tracing option has its calls traced, as `client.messages.create(...)` is above.

**Does the position of the registration matter?**

It does. Run `trace.set_tracer_provider(provider)` ahead of the first Claude API call that you want traced.

**One of my clients floods the console. Can I silence only that one?**

Build it with tracing disabled:

```python
quiet_client = Anthropic(open_telemetry=False)
```

Spans are then off for `quiet_client`. The setting applies per client, so the provider registration and the other clients need no change.

**How do I see a Claude call as part of my own operation?**

Make the SDK call while one of your spans is active. Your span becomes the outermost of three layers: it holds the SDK span, and the SDK span holds the API span.